**Telling Zoom errors 4709, 4711 and 4735 apart**

*I'm writing a cheat sheet for my team. My notes say 4711 is about scopes, 4709 is the redirect address, and 4735 is a bad refresh token. Did I get those right?*

Yes, all three agree with the zoom-oauth skill in the partner-built Zoom plugin. Error 4711 is a scope mismatch, so scopes are the thing to inspect. Error 4709 is a redirect URI mismatch, raised when the callback address does not match exactly. Error 4735 means the refresh token is invalid, which the skill ties to not saving the new refresh token that comes back from each refresh. The skill sends each code to its own guide: Scope Issues for 4711, Redirect URI Issues for 4709, and Token Refresh for 4735.